A Deficiency, in the sox-testing skill of the finance plugin from Anthropic's knowledge-work-plugins repository, is defined this way: "A control does not allow management or employees to prevent or detect misstatements on a timely basis." The skill lists three things for Claude to consider when assessing one: the likelihood of misstatement, the magnitude of potential misstatement, and whether compensating controls exist. The definition appears in step 6, Document Control Assessment, of the SOX testing workflow. Assessments should be reviewed by qualified financial professionals before use in audit documentation.